**Q: First time doing this, so the big picture would help. How does a Docker Compose host get moved to a new connect token for a Claude Enterprise MCP tunnel?**

It takes three steps, all run in one shell from the install's deployment directory:

1. Store the new token in `data/connect-token`, after making sure that your secrets manager holds the old one.
2. Start a second tunnel client, which reads the new token at startup.
3. Stop the old tunnel client once the new one has authenticated.

Stay in the same shell, because later commands use the container IDs saved in the variables `OLD` and `NEW`. There is one precondition: two clients run side by side for a short time, so the tunnel must be below its tunnel client limit before you begin.